Too many hits and no hits at all both stop a text replacement, and Claude has to be told which one happened. When the old text appears in three places, a fitting reply is "Error: Found 3 matches for replacement text. Please provide more context to make a unique match." Absent text gets the message shown below. Either way, the reply is a `tool_result` flagged `"is_error": true`, answering a `str_replace` call from the Claude API's text editor tool (`str_replace_based_edit_tool`).

```json
{
  "role": "user",
  "content": [
    {
      "type": "tool_result",
      "tool_use_id": "toolu_01A09q90qw90lq917835lq9",
      "content": "Error: No match found for replacement. Please check your text and try again.",
      "is_error": true
    }
  ]
}
```